**Does the premium for writing to Claude's prompt cache go up on the bigger models, say Claude Fable 5.2 versus Claude Haiku 5.5?**

The multiplier stays the same. Every current Claude model charges 1.25x its input price to write the default 5-minute cache and 2x its input price to write the 1-hour cache. Cache reads are the part that varies by model.

Budget for misses as well as first writes. When a request misses the cache, the entire prefix (the repeated start of the prompt) is charged at the write price, not the read price, and this happens with both durations. A miss therefore costs 1.25x input across the whole prefix on the 5-minute setting and 2x on the 1-hour setting.